**Approval steps in tres-settings-management**

The `tres-settings-management` skill in the TRES Finance plugin for Claude Code requires explicit approval for every mutation, meaning every GraphQL operation that changes a setting. Claude is told to follow four steps:

1. Show a summary table with **Setting**, **Current Value** and **New Value**.
2. Ask: "Shall I apply these changes to **{orgName}**?"
3. Proceed only after the user confirms.
4. After execution, show the confirmed result from the mutation response.